**How to request and approve a directory connector on a Claude Team plan**

The Connectors Directory is Claude's catalog of connectors, which are MCP servers that link Claude to other apps and services. These steps cover a Team plan member who lacks permission to enable connectors and the Owner who answers that member.

*As the member*

1. Open the directory for your own account at claude.ai/customize/connectors.
2. Find the connector you need. Without permission to enable connectors, you see a **Request** button on each directory connector where a connect action would otherwise be.
3. Select **Request**. Your request goes to the Owners of your organization, and the button reads **Requested** for as long as the request is pending.
4. Return to the connectors directory later. Claude shows you the outcome the next time you open it.

*As the Owner*

1. Go to **Organization settings > Connectors** at claude.ai/admin-settings/connectors, which is where Owners on Team and Enterprise plans reach the directory for the organization.
2. Look above the connector list for the section titled **Requested by your team**.
3. Alternatively, open **Notifications** in **Organization settings** and select the **Requests** tab, which lists each connector that has been requested.
4. Decide on each request. Both locations offer the same two choices: enable the connector for your organization, or dismiss the request.